The owner of an internal ticketing service messages the DevOps team: requests from Claude Code sessions are arriving with placeholder text in the form `secret:<id>` where the real token should be, so none of them authenticate.

The sessions run behind the self-hosted Agent Proxy, and the credential was meant to be a secret reference, an id that points to an entry in the proxy's secrets file. When a host that sessions call receives the literal `secret:<id>`, the fix is in how the credential was entered. Re-enter it with the **Use secret references from your self-hosted agent proxy** checkbox selected. If the request is then refused, start by confirming that `SELF_HOSTED_AGENT_PROXY_SECRETS_FILE` is set and that the id is in the secrets file.